**Q: Any numbers on whether Amira improves reading?**

A: Anthropic's case study on Amira Learning gives two. Students reading with Amira, the company's AI reading assessment and tutoring product, experience 70% faster reading growth, and they gain a minimum of 7+ extra weeks of growth in one school year. The case study says that multiple independent research studies demonstrate Amira drives far greater reading growth than other leading reading technologies. It does not name those studies individually.